**I hit Validate on my plugin and got only "Couldn't validate that repository." There's no list of findings at all. Where did my report go?**

No report was produced. Certain problems with a repository halt the Claude plugin directory's validation before it gets as far as a report. In that case the submission form in the developer portal shows a single error, such as **Couldn't validate that repository**, and lists no findings. An empty findings list here doesn't mean that the plugin passed. To track down the cause, look at the tables in the Claude plugin pre-submission checklist that describe what validation and the scan check. The checks that end validation early are marked "Validation stops" there.